**Q: Minimum fields to create an issue in Canopy?**

Three: a UUID `projectId`, a `type` and a `summary` of 1 to 255 characters. That is how the Zod `CreateIssueSchema` is written in the Canopy build plan, the JIRA-like app specification in Anthropic's archived riv2025-long-horizon-coding-agent-demo repository. If you leave them out, `priority` becomes `'Medium'`, and `labels` and `components` become empty arrays. Optional fields include `storyPoints` (from 0.5 to 100), `assigneeId`, `epicId`, `parentId`, `sprintId`, `dueDate` and `timeEstimate`, which must be a non-negative integer.

```typescript
projectId: z.string().uuid(),
type: IssueType,
summary: z.string().min(1).max(255),
priority: Priority.default('Medium'),
storyPoints: z.number().min(0.5).max(100).optional(),
timeEstimate: z.number().int().min(0).optional(),
```

`IssueType` accepts `'Epic'`, `'Story'`, `'Bug'`, `'Task'` or `'Sub-task'`.